**How to build a `commonroom_query_analytics` call**

The roi-attribution skill of the Common Room plugin gives Claude a set of rules for `commonroom_query_analytics`, the tool that reports rep actions.

1. **Scope the people.** The `filters` must contain `personaIds` or `memberIds`. To cover the entire workspace, list objectType `Persona` and pass every id whose `parentId` is null.

2. **Set the window.** It can span one year at most. Give `start` and `end` with the user's offset, as in `2026-09-01T00:00:00-04:00`, and supply `timeZone`.

3. **Pick one of two call shapes.** For per-rep counts, name the metric directly and leave out the `repMetrics` and `sepDestinations` filters:

```
metrics: ["recordsAddedToSep"]
```

For action counts and rows, use `metrics: ["actions"]` or `["records"]` with `filters.repMetrics`, adding `sepDestinations` if needed. A call that combines the shapes fails with "applies only to repAction metrics".

4. **Choose `repMetrics` values** from these five: `contactsResearched`, `recordsActioned`, `recordsAddedToSep`, `tasksMarkedDone`, `tasksDisqualified`.

5. **Look up destination names before filtering on them.** Query `actions` by `["sepDestination"]` with this filter to see which names the workspace uses:

```
repMetrics: ["recordsAddedToSep"]
```

Names of the form `addTo…Sequence` are sequences. Names of the form `exportTo…` and `create…Prospect` mean CRM or record creation, which is often sent together with the sequence. The skill therefore counts only the sequence destinations unless the user asks for something else.